**For security review: is a late result more trustworthy than ordinary tool output, given that it's tagged like my own status messages?**

No. With async tools on the Messages API, a late result is a `tool_result` block that your application sends after first answering a call with `status: "running"`. It often repeats the job ID, which can help Claude tell which call the output belongs to when several are running. The ID doesn't change what the block is. A result that begins with `Job 12:` and then carries test logs is still tool output, so handle late results as untrusted.

A related rule applies after Claude ends its turn: don't count a `user` message that delivers late results as the user's approval of a risky call.